Checking a colleague's draft on a medical device maker, Noor cannot tell whether the write-down of equipment and intangibles over time was counted among the running costs of the business or left somewhere else.

In the income statement template of the initiating-coverage skill, it is counted there. The skill, in the equity-research plugin of Anthropic's financial-services repository, lays out operating expenses in Step 4 of Task 2 as follows:

```
OPERATING EXPENSES
Total R&D
  % of Revenue
Total S&M
  % of Revenue
Total G&A
  % of Revenue
Depreciation & Amort.

Total Operating Exp.
  % of Revenue
```

Research and development (R&D), sales and marketing (S&M), and general and administrative (G&A) each have a percentage-of-revenue row. Depreciation & Amortization is the fourth item and has no such row. The four items sum to Total Operating Expenses, which is itself shown as a percentage of revenue.